Fifty vending machines report their stock to one operator, whose Claude API assistant polls them a turn at a time. The same company has a fault-finding flow where each test depends on what Claude concluded from the previous reading.

Only the first job suits programmatic tool calling, where Claude writes a script that calls your tools inside a code execution container (tool version `code_execution_20260120` or later, on a supporting model such as `claude-opus-5-5`). Fan-out or parallel work over many items, like checking 50 endpoints or looking up 20 records, is a strong fit. A script could loop like this:

```python
for machine in machines:
    stock = json.loads(await get_stock({"machine_id": machine}))
    if stock["empty_slots"] > 0:
        print(machine, stock["empty_slots"])
```

The fault-finding flow is a weak fit. It is strictly sequential, and since Claude must reason over each result before the next call, a script cannot skip the model round trip.